**How can I run the beta tool runner in Python without a server-side thread?**

Turn it off when you create the runner. The Claude SDK's beta tool runner uses a message thread by default; message threads are a beta feature that keeps the conversation on the server briefly so later requests send only new messages. In Python, pass `thread=False`:

```python
tool_runner(..., thread=False)
```

TypeScript uses `toolRunner({ ..., thread: false })`, C# uses `ToolRunner(parameters, tools, thread: false)`, and Go uses `BetaToolRunnerParams{DisableThread: true}`.

If you keep the default, a runner that creates its own thread uses `continue_unthreaded`. It carries on without `thread` after a `thread_unsupported_request` error, or when the first continue request after a replay returns `thread_not_found` again.